**How many actions per segment prompt? QuickDesign skill, Seedance, multi-segment video.**

One. The QuickDesign skill's narrative-arc reference says each segment's prompt should carry ONE prescriptive action line, meaning a single sentence that tells the video model what the subject does. That line names the beat, the step of the planned storyline that the segment covers, and it has to be concrete enough that Seedance, the video model generating the clip, can render it. The reference adds that timestamps help, and offers this wording as a sample: "around the third second she lowers her hand…". The skill's guidance also warns against writing independent micro-actions across segments, since those give the video no through-line.